**Minimal steps for Zoom Meeting SDK on Electron?**

The Electron setup guide in the partner-built Zoom plugin, in Anthropic's knowledge-work-plugins repository, gives a minimal checklist of five steps:

1. Add the Meeting SDK Electron package and its native artifacts.
2. Wire the preload and main process APIs that invoke the SDK.
3. Implement a secure backend endpoint that generates the JWT (JSON Web Token).
4. Add app-level lifecycle handlers for init, auth and join.
5. Add structured logging around SDK callbacks and error codes.

Step three is server-side work, while the package, process wiring and lifecycle handlers belong to the Electron app. The checklist describes how the integration is structured and is not an install script.